**Q: Checking my understanding: a `commonroom_query_analytics` call needs people ids in its filters even when I want the whole workspace?**

Yes. According to the Common Room roi-attribution skill, the `filters` of every such call need `personaIds` or `memberIds`. To cover the whole workspace, use `commonroom_list_objects` with objectType `Persona` and pass every id whose `parentId` is null.

Time windows have rules as well. A window is at most one year long. It is given as `start` and `end` with the user's UTC offset, for example `2026-09-01T00:00:00-04:00`, together with `timeZone`.